Architects at a design practice already query their drawing register from claude.ai every day. An engineer has now stood up a second deployment for the same connection and sees that Claude still answers. Does that prove the new one works?

The proof has to appear in the new deployment's own log. This is another install of an existing MCP tunnel in Claude Enterprise, here on Docker Compose. A signed-in member asks Claude to use one of the connector's tools, and within 2 minutes the engineer reads this install's log for `mcp-proxy`, the tunnel stack's proxy:

```bash
docker compose logs --since 2m mcp-proxy | grep "request completed"
```

They repeat the test until this install's log shows `request completed` with status `200` or `202`. The drawing register already has a connector, so nobody adds a second one.